**Plugins from a registered marketplace don't load**

Registering a marketplace in Claude Code doesn't guarantee that its plugins load. Organization policy is enforced at load time as well, so a marketplace left out of `strictKnownMarketplaces` or named in `blockedMarketplaces` (both managed settings) can have one or more plugins go unloaded. To confirm the cause, type `/plugin` in a session and open the **Errors** tab. The entry reads `Marketplace "<name>" is blocked by enterprise policy` or `Marketplace "<name>" is not in the allowed marketplace list`.